The `ant` CLI for Claude Platform accepts Workload Identity Federation settings from the same environment variables that the Claude SDK reads, such as `ANTHROPIC_FEDERATION_RULE_ID`, `ANTHROPIC_ORGANIZATION_ID`, `ANTHROPIC_SERVICE_ACCOUNT_ID` and `ANTHROPIC_IDENTITY_TOKEN_FILE`. It can alternatively take the settings as four flags: `--federation-rule`, `--organization-id`, `--service-account-id` and `--identity-token-file`.